**Finding what a workflow run consumed**

Work done inside a dynamic workflow run draws on the budget of its Claude Managed Agents session (beta), and the run's model requests are included in the session's usage. A developer who wants figures for the run won't find them in the `workflow_run` events, which contain none. The detail sits one level down, with the threads the run works through. Each of them has its own `usage` to read.